Retention and PII are the two questions that `/claude-api build-eval` raises before any production logs are sampled for an eval of a Claude application. The first asks whether a retention policy will force the data to be deleted. The second asks whether the data contains personally identifiable information that cannot sit in a repo. Being able to reach the logs today answers neither. An eval built on data that must be discarded cannot be re-run next quarter, which makes it worse than a synthetic eval that can be.